**Our brand plugin is published. What do I click in the admin console?**

*We manage Claude Desktop on 3P through the Enterprise Admin Console, and I can't tell whether this lives under Plugins or Capabilities.*

Both pages are involved:

1. Under **Organization settings > Desktop 3P > Plugins**, add the marketplace that holds the plugin. Enter its full 40-character commit in **Ref**, since a branch or tag won't do.
2. Under **Organization settings > Desktop 3P > Capabilities**, find the **Design systems** row and list each plugin as `plugin@marketplace`, for example `acme-design-system@acme-brands`. The first entry is the organization's default.
3. Click **Save changes**.

**Artifacts** must be on, along with **Design**, **Slides**, or both (before Claude Desktop 6.6395.0, **Design** must be on). Users get the new list after restarting the app.